Settings > Appearance is the page in the Claude app that holds the visual preferences. It contains Theme, which controls light and dark mode, and two font controls, Interface font and Response font. The app also has an older Settings layout, and in that layout the same options are on Settings > General instead. To reach Settings, log in and click your initials or name in the lower left corner.